**Toolset constructor options are fixed after construction**

The constructor options of the browser and computer toolset classes, in beta in the Claude Python and TypeScript SDKs, can't be changed once the instance exists. The rule covers the options both classes share, which are `configs`, `confirm`, and `tool_configs` (`toolConfigs` in TypeScript). It also covers browser-only options such as `url_policy` / `urlPolicy` and `file_policy` / `filePolicy`.